**Q: My classifier feels slower than I'd like. What can I actually change to get Claude to respond faster?**

There are four levers: the model, the effort level, the shape of your prompts, and streaming the output.

For the model, Claude Haiku 5.5 (`claude-haiku-5-5`) is rated Fastest in comparative latency within the current lineup and is built for latency-sensitive work such as classification. For effort, the `effort` parameter steers how deeply Haiku 5.5 thinks, and it defaults to `medium` on the Claude API. Prompt shaping matters because actual latency depends on prompt length and output length as well as thinking effort. Streaming the output is the remaining technique. Anthropic's Reduce latency guide covers all four.